**Swapping the key on an existing workspace**

*We attached one key to a Claude Platform workspace a while back and now want a different one. I figured attaching the new key would just overwrite the old one, but it was refused. How do I swap them?*

You can't swap them on that workspace. Once a workspace has a customer-managed encryption key (CMEK), that key can't be replaced, and trying to attach another one is refused with this message:

```text
This workspace already has a different external key attached.
```

The way to use the other key is to create a new workspace for it. The refusal comes from the existing workspace already having a key, so repeating the attachment there gives the same result.